Red in a patent claim chart spreadsheet means the state is `not-found`, and orange means `needs-evidence`. Yellow is shared by three cases: `construction-dependent`, `partial`, and DOE, the doctrine of equivalents. A cell left white is `mapped`. This four-color scheme applies to patent charts, in Excel or Google Sheets, written by `/claim-chart`, a skill in the litigation-legal plugin that Anthropic publishes in its claude-for-legal GitHub repository.